Some museums using an audio-guide scriptwriting tool suddenly see generation fail, while others work normally. The tool calls Claude Models on Google Cloud (Google managed) through the Python `AnthropicVertex` client and tags each call with the museum's user profile ID, which attributes the request to that end customer. Logs show a `400` for the failing museums. Their IDs were recently re-entered by hand in an admin form, and several were cut short.

Claude Models on Google Cloud (Google managed) rejects a request carrying a malformed user profile ID with a `400`. The fix is to restore the exact IDs of the profiles the company created. On this platform the ID belongs in the `anthropic-user-profile-id` header, not the request body; the latest SDK client sends the header when you pass the ID in its user profile argument. A later success still doesn't confirm the ID matches a real profile.